**Q: For error handling on the Claude API's project tag key lookup: are there endpoint-specific codes, and where in the response do they show up?**

Get Project Tag Key (`GET /v1/organizations/apps/project_tag_keys/{project_tag_key_id}`) has two specific codes, and each appears as the value of `error.details.error_code` in the response body:

- `cmek_key_disabled` comes with HTTP status 400.
- `sandbox_egress_restricted` comes with HTTP status 403.

Those two aren't the whole list of possible failures. Like any method, this one can also return the general HTTP errors. It returns `404` when the `anthropic-beta: ce-project-tags-2026-10-09` header is missing or when the organization doesn't have access to project tags. The Admin API for project tags is in beta for eligible Claude Enterprise organizations.